**Q: If I grade RAG answers with Claude, won't it fail anything that isn't worded like my reference answer?**

The recorded end-to-end run of the Claude Cookbook RAG guide, published July 2, 2024, showed otherwise. There, Claude 3.5 Sonnet as judge typically marked an answer correct when it used different wording or formatting, added detail that did not conflict, or left out a supplementary point. One answer that omitted the state-of-the-art claim about `voyage-code-2` still passed. What generally mattered was that the Generated Answer neither contradicted the Correct Answer nor missed critical information. Exceptions occurred: one answer was failed because its extra claims were unverified and possibly inaccurate, and another because it omitted the delays in `tool_use` streaming deltas.